**Worked example: fixing a CLAUDE.md that lacks a build command**

Suppose a repository's `./CLAUDE.md`, the file that gives Claude Code its primary project context, does not say how to run the project. The claude-md-improver skill, from the CLAUDE.md Management plugin in Anthropic's claude-plugins-official repository, uses this case to illustrate a proposed update. Its stated reason is "Build command was missing, causing confusion about how to run the project." The addition is a Quick Start heading followed by these commands:

```bash
npm install
npm run dev  # Start development server on port 3000
```

The addition can be checked against the skill's four key principles for a great CLAUDE.md.

- *Concise and human-readable:* it is two lines and one comment. The skill prefers dense content over verbose content.
- *Actionable commands that can be copy-pasted:* both lines can be pasted as written. The skill advises that all documented commands be copy-paste ready.
- *Project-specific patterns, not generic advice:* the comment names this project's port.
- *Non-obvious gotchas and warnings:* this addition contains none, so any quirks found in the code would need their own entry.

Material like this matches the skill's recommended Commands section, which covers build, test, dev and lint. A next step is to check whether other recommended sections are relevant and missing. Architecture would describe the directory structure, Key Files would name the entry points and config, and Code Style would state the project's conventions. Each change is shown to the user and applied only after approval.